On one platform, a Claude Managed Agents agent has no memory directory mounted in its sandbox and accesses its memory store (beta, text documents that persist across sessions) through memory tools that the service runs. Requests for memory stores there leave out `agent-memory-2026-07-22` and use `managed-agents-2026-04-01` as the beta header. That platform is Amazon Bedrock, and AWS's documentation covers the setup steps.